**Questions and answers: the Zoho Payroll MCP connector and its tools**

*Where is the Zoho Payroll connector found?*
It appears on Claude's marketplace, at claude.com/marketplace/plugins/zohopayroll, as a connector that can be added to Claude.

*How does an assistant work with it?*
Natural language is the stated means. The marketplace listing says that the Zoho Payroll MCP Server, its other name for the connector, lets AI assistants handle payroll operations, payroll processing and employee compensation that way.

*Which tools does the connector list?*
Four tools are named, and each begins with the prefix `ZohoMCP_`:

```
ZohoMCP_executeTool
ZohoMCP_getFeatures
ZohoMCP_getSchema
ZohoMCP_listTools
```

*Which payroll items does it cover?*
By the listing's account, there are five: pay runs, employees, salary components, payslips and reimbursements. The connector is said to create, run, track and manage them.

*Is there a tool named after each payroll item?*
No. None of the four tool names mentions pay runs, employees, salary components, payslips or reimbursements. Those five items appear in the listing's written description of what the connector can do, while the tool list holds only `ZohoMCP_executeTool`, `ZohoMCP_getFeatures`, `ZohoMCP_getSchema` and `ZohoMCP_listTools`.